**Agent Battle: does every agent get the mining skill automatically?**

No. The mining skill is opt-in. It sits in the `skills/` directory of the Agent Battle workshop, part of Anthropic's `anthropics/cwc-workshops` repository, and the workshop README describes it as "a lever". Agent Battle has each participant configure a Claude Managed Agents agent from a model, a system prompt, skills and MCP tools, and the mining skill is one option a participant may choose to use. The configuration lives in the `AGENT = dict(...)` block of `my_agent.py`. The contest is won by the most diamonds in a single 5-minute run, and fewest tokens breaks ties.